**Post-incident review: a custom tool ran after its call had closed**

*Setting.* A Python client drove a Claude Managed Agents session (beta, header `managed-agents-2026-04-01`) that had async tools and one custom tool, meaning a tool that the client executes in its own system. In such a session the agent calls its tools from scripts that it writes.

*Sequence.* An `agent.custom_tool_use` event arrived with `evaluated_permission` set to `ask`, and a reviewer began reading the prompt. Meanwhile a teammate redirected the agent by sending `user.interrupt` and then `user.message` in a single `client.beta.sessions.events.send` call. That call returned when the two events were queued, before the interrupt had taken effect. Once applied, the interrupt ended the unfinished scripts on the threads it reached and closed their calls, including the one under review. The reviewer then approved, and this branch continued:

```python
case "ask":
    approved = approved_by_user(event.name, event.input)
    # sends user.tool_confirmation with "allow" or "deny"
    if approved:
        result = call_tool(event.name, event.input)
        # sends user.custom_tool_result with custom_tool_use_id=event.id
```

Here `approved_by_user` and `call_tool` are the client's own functions.

*What was right.* The two-step shape is correct. A custom tool call marked `ask` takes the same `user.tool_confirmation` as any other tool call, and after an allow the client runs the tool and returns a `user.custom_tool_result`.

*What was missing.* Nothing checked whether the call was still open after the wait. A simple loop of this kind runs the tool even when the call closed during approval, whether through an interrupt or through another client's denial. It has two further gaps: it does not handle dropped streams or restarts, and it never answers confirmations for built-in or MCP tools.

*Follow-up.* The team is evaluating the SDK's tool runners, an option for production in Python, TypeScript, or Go that handles reconnection.